**`strictPluginOnlyCustomization` and `sshHostCommands`**

`strictPluginOnlyCustomization` can restrict Claude Desktop to the `sshHostCommands` entries that an administrator deploys, turning off the ones users add themselves. These entries run a tool that creates a remote machine. Set the key in managed settings to `["hooks"]`, or add `"hooks"` to the array if the key is already set:

```json
{
  "strictPluginOnlyCustomization": ["hooks"]
}
```

The same value can also stop Claude Code hooks from user, project, and local settings, depending on your other managed sources.